A hiring-workflow tool runs a cleanup job that deletes stored credentials and disconnects any client whose renewal is rejected. One client's Claude organization has been suspended, and the job is about to remove it.

That cleanup would discard a token that can still become useful. In Linked billing, part of Claude Platform OAuth (beta), token refreshes for a customer whose organization is suspended get `invalid_grant` from `auth.claude.com`. The refresh token works again after the suspension ends.

The tool should stop refreshing that client, keep the refresh token in its secret store, and not unlink the client. The `invalid_grant` response doesn't reveal whether suspension is the reason. To find out, ask [Anthropic support](https://support.claude.com/en/articles/9015913-how-to-get-support), or your Anthropic account team if you have one, and do so before linking the client again.